Five reviewers at an insurer face a queue of agent-written pull requests that grows faster than they can read. Their manager needs a way to finish the migration on time.

Step 3 of Anthropic's guide "How to prepare for AI-driven code modernization projects" addresses this with the promotion policy. Agents produce changes far faster than any human team can review them diff by diff. The promotion policy is a tiered review path, written down and agreed in advance, that sets the depth of human review for a change so the modernization can finish on an acceptable timeline.

The guide advises the manager to work it out with the reviewers themselves and to fit it into the organization's existing change-management process wherever possible. Details will differ by organization and by the risk tradeoffs it faces.